Provisioning a workspace for every new project, and staffing it, can run as code on Claude Platform. Creation, listing, archiving and membership changes all have endpoints, which belong to the Admin API because workspaces and organization members are managed for the organization as a whole. Don't reuse an application's single-workspace key for that job. Keys limited to one workspace, workspace keys among them, can't be used for these calls.